A dental office manager named Priya signs off on ad spending for the practice and wants one consistent layout for each proposed change, so she can decide quickly.

The gotchas file of the ad-manager skill, in Anthropic's Small Business plugin, shows such a layout as its "good" approval example. The dollar figures below are sample data:

```
Change:      Reduce "Retargeting — All Visitors" daily budget
Costs today: USD 1,200 a month (USD 40/day)
After:       USD 840 a month (USD 28/day)
Net:         Saves USD 360 a month. Expect roughly 4 fewer leads a month.
Reversible:  Yes, immediately
Proceed?
```

Each field answers a question Priya would otherwise have to ask. Change names the action; Costs today and After give monthly and daily amounts; Net states the savings and the expected effect on leads; Reversible says whether it can be undone. The block closes with "Proceed?", leaving the decision with her.